**Q: My code in the Anthropic Rust SDK needs to deal with the API's fields and variants. Should I write out my own types and lists of names, or is there a preferred way?**

The anthropic-sdk-rust CLAUDE.md prefers generated types to hand-written copies. Where the language generates constants, you use them instead of string literals. It also prefers code that passes through whatever it doesn't handle, because such code needs no complete list of generated fields, variants or names.

If you do keep a list, it may need a tripwire test, which compares a hand-written list with the generated type it came from. That test is needed only where a missed member would cause a bug, such as a new field being dropped quietly.